`app/prompts/diagnostics.md`, the prompt of the `diagnostics` subagent in the support-desk example of anthropics/single-agent-loop-kit, was left unchanged when variant v1 of the "as-tool" example run turned that subagent into the tool `diagnose_device`. The older path was not destroyed either. As recorded for the 2026-10-09 run, the old delegate route still worked in code and was intact on the `main` branch.